A farm-equipment dealer has a repair-guidance agent for its technicians. The developer wants the model's answers to reach the server in one piece, because the company's relay refuses piecemeal delivery and can't be changed. He looks for an off switch that works with his current provider.

In self-hosted Claude Managed Agents, replies stream in every configuration except one: the server uses the `gateway` provider and that provider's `streaming` setting is off. The full name of the setting is `inference.gateway.streaming`. A server on any other provider streams, so he has to switch to `gateway`.

First, he raises the read timeouts of the relay, called a model gateway, and its proxies to match `limits.model_call_timeout` (20 minutes by default). Next he removes settings that `gateway` rejects, such as `inference.model_fallback`, so the server can start. He then switches providers, sets `inference.gateway.streaming` to `false` and applies the change.